A payroll-software team is puzzled: twice they have upgraded their onboarding agent to a newer Claude model with a direct API call, and twice the old model has returned right after a routine infrastructure rollout.

The agent runs on Claude Managed Agents (beta), and the team manages it with the Terraform provider. The agent's Terraform resource still names the old model, so each `terraform apply` changes the model back, undoing the direct update.

The lasting fix is to edit the agent's resource. The team puts `model` there as an object that holds the new model's ID plus each setting they chose, such as `effort`, `speed` or `inference_geo`. A setting left out of the object is reset, since updating to a new model replaces the whole value. Teams that use `ant apply` see a different symptom for the same mistake: after an outside update, the next `ant apply` refuses to run.